Edits made to harness files for a variant such as `v2` need to be recorded in a form that the claude-api skill's eval report can display. The expected form is a unified diff whose paths are the real source paths in the user's project for the Claude app. Saved in the variant directory, this diff is named `change.patch`. Only non-baseline variants need one, and it supplies the diff view under Harness Changes.